**Capacity planning for scripts that create sessions on the Compose stack**

Before you automate session creation against the development Docker Compose stack of self-hosted Claude Managed Agents, count its workers. A worker is the process that runs a session's sandbox container, where the agent's tools execute. The stack starts 10 of them, and each serves a single session's container at a time.

Consider a setup script, where `AGENT_ID` and `ENVIRONMENT_ID` already hold the IDs of an agent and of the stack's `compose-sandbox` environment:

```bash
for i in $(seq 1 10); do
  ant beta:sessions create --agent "$AGENT_ID" \
    --environment-id "$ENVIRONMENT_ID" --transform id --raw-output
done
```

No message has been sent, yet the pool is full. A session takes a free worker the moment it is created, and one that never receives a message can hold on to that worker for as long as an hour. Any other session's tool calls now wait until a worker frees up. Creating each session only when a message is ready for it keeps silent sessions out of the pool.

If the pool is already full, find out who holds the workers. In the terminal kept for `docker compose`, print the session ID behind each sandbox container:

```bash
docker ps --filter label=cma-server.sandbox --format '{{.Label "cma-server.session"}}'
```

Then, in the terminal where `ant` points at your server, archive each listed session that you don't use:

```bash
ant beta:sessions archive --session-id <session-id>
```

The session that is waiting will be missing from the printed IDs, since it does not have a container yet.